A logistics software vendor deploys a delivery-note parser into whichever cloud each customer uses. The team needs Claude to return schema-shaped JSON everywhere and wonders whether the cloud or model choice will block that.

Structured outputs, which make Claude's responses follow a schema, are available on every model through the Messages API (`/v1/messages`). The supported platforms are:

* Claude API
* Amazon Bedrock
* Amazon Bedrock (bedrock-runtime)
* Claude Platform on AWS
* Claude Models on Google Cloud (Anthropic managed)
* Claude Models on Google Cloud (Google managed)
* Microsoft Foundry

The parser can call the Messages API on any of these with its schema in `output_config.format`, the setting for JSON outputs. One limit affects the architecture: Managed Agents doesn't offer structured outputs. A step that depends on them has to be a Messages API request.